A colleague sends a link for hooking a fleet of rental bikes' repair logs up to Claude, but clicking it lands the developer on a different settings page in claude.ai.

The link was meant to open **Tunnels** under **Organization settings**, where MCP tunnels for Claude Enterprise are managed. When that page is missing, or its link opens another settings page, two things need checking. First, you must be an Owner (Owner or Primary Owner) in an organization on the Enterprise plan. Second, no compliance configuration may rule out tunnels. If both checks pass, ask your Anthropic account team for access to MCP tunnels.

A related state can look like a bug: the **Tunnels** page loads but allows only archiving and revoking. That is expected when the organization has lost the use of tunnels.